**Anthropic Human Review and the combined storage request**

Anthropic Human Review affects storage setup for a platform offering Enterprise Frontier Safeguards (EFS) on Claude Platform. As long as it is on for a workspace, Anthropic refuses an attempt to attach a bucket or key. The fix uses the Admin API: send one request that sets both storage fields, so that the bucket is attached and Human Review is turned off together.